A volunteer coordinator at a community garden has a plot application in PDF form and wants Claude to fill it in for a new member. She cannot tell whether the blanks are real input boxes or just printed lines.

The pdf skill in Anthropic's anthropics/skills GitHub repository settles that question before anything else. A skill is a folder of instructions and scripts that Claude loads for a specialized task. Its FORMS.md file opens with a warning: "CRITICAL: You MUST complete these steps in order. Do not skip ahead to writing code." The first step is a check, run from the directory that holds FORMS.md:

```
python scripts/check_fillable_fields.py <file.pdf>
```

The result decides the route. If the application has fillable form fields, Claude is told to follow the "Fillable fields" instructions. If it has none, Claude is told to follow the "Non-fillable fields" instructions.